# How to summarize social sign-ins and identity checks with the Claude Compliance API

This procedure produces one readable line per event from three activity types in the Claude Compliance API feed.

**1. Request the types.** Filter with `activity_types[]`, and keep paging until `has_more` is `false`.

```
GET /v1/compliance/activities?activity_types[]=social_login_succeeded&activity_types[]=step_up_authentication_succeeded&activity_types[]=step_up_authentication_failed
```

**2. Read the social sign-ins.** A `social_login_succeeded` activity means a user signed in successfully through Google, Apple or Microsoft. The `provider` field is `"google"`, `"apple"`, `"microsoft"` or `"unspecified"`. Two further fields are optional: `auth_method` (`"social"`, `"unspecified"` or null), which older activities recorded before its introduction may lack, and `mfa_method` (`"not_used"`, `"unspecified"` or null).

**3. Read the step-up checks.** A step-up check is an additional identity check. The `step_up_authentication_succeeded` activity shows that the user completed one to confirm a sensitive action, and `method` reports how: `"device_key"`, `"webauthn"` or `"unspecified"`. The `step_up_authentication_failed` activity shows that a check failed. Its `method` is the attempted method, drawn from the same values, and its `reason` is `"challenge_rejected"`, `"verification_failed"` or `"unspecified"`.

**4. Format each item of the response's `data` array.** This Python function works on the parsed JSON.

```python
def describe(a):
    kind = a.get("type")
    if kind == "social_login_succeeded":
        return (f"sign-in via {a['provider']}, "
                f"auth={a.get('auth_method')}, mfa={a.get('mfa_method')}")
    if kind == "step_up_authentication_succeeded":
        return f"check completed with {a['method']}"
    if kind == "step_up_authentication_failed":
        return f"check failed with {a['method']}: {a['reason']}"
    return kind
```

The function indexes `provider`, `method` and `reason` directly because they are not optional, and it uses `.get()` for the fields that may be missing.